**Taking back a message that is still waiting**

Jonas maintains a chat interface for a team of game designers, built on the Claude Agent SDK for TypeScript. Designers often type a follow-up while the agent is busy, notice a mistake, and ask him for an undo button that removes the message before the agent acts on it.

Version 0.2.76 of the SDK added the `cancel_async_message` control subtype for this case. It drops a queued user message before execution, and it identifies the message by its UUID. Jonas's interface therefore needs to keep the UUID of each message that it queues, and the undo button uses that UUID in the cancellation.

The feature applies to messages that are still queued. It is a way to drop a message before it runs, so the button belongs on waiting messages only.